**Q: We run Claude Desktop against Amazon Bedrock and would like updates to work without opening `api.anthropic.com`. Do we have to give up auto-updates?**

You don't. Set `updateViaUpdatesHost` to `true`, and Claude Desktop on third-party (3P) fetches the update feed from `releases.claude.com` instead of `api.anthropic.com`. Updates then no longer depend on `api.anthropic.com`.

Allow `releases.claude.com` on your perimeter firewall, and leave `downloads.claude.ai` open, because the update binaries are still served from there. The setting covers the update feed only. Other features can still need `api.anthropic.com`, such as Claude Code usage telemetry while `disableNonessentialTelemetry` is `false`, or the Web Fetch domain check in Code sessions when `skipWebFetchPreflight` isn't `true`.